**The user chose to connect this MCP server, so I figure its icons are safe to load like any other asset in my app. Am I wrong?**

Yes. Under the Model Context Protocol specification (2026-07-28), consumers of icon metadata MUST take security precautions to prevent compromise. Both the metadata (the `Icon` object's fields) and the image bytes themselves are to be treated as untrusted input. Three categories of risk need defending against: network, privacy and parsing. In practice that includes accepting only HTTPS or `data:` URIs, fetching without credentials, verifying that the icon shares the server's origin, withstanding oversized images, and validating MIME types and file contents before rendering.